Writing the outputs file for a genealogy-research assistant, a developer wants a definite list of what the web app should receive from Terraform. The app starts Managed Agents sessions through the Claude Platform SDK, because the Anthropic Terraform provider (`anthropics/anthropic`) has no session resource.

Five values are candidates:

| Value | Needed? |
|---|---|
| the agent's `id` | required |
| `environment_id` | required |
| the agent's `version` | optional |
| `vault_ids` | optional |
| memory stores to mount as `resources` | optional |

The first two are enough to start a session. This assistant also mounts a memory store, so the developer outputs that store for `resources` and leaves out `version` and `vault_ids`. The app passes the output values to the SDK's method for creating a session.